# Five wrong assumptions about Claude usage reporting

Each belief below misreads the Usage and Cost Analytics API, a beta API that reports an organization's historical Claude token usage and cost.

**"Passing `limit=10` gives me ten rows."** With the Anthropic SDK or the `ant` CLI, it doesn't. Both keep fetching pages while you read results, so `limit` decides only how many rows arrive per page. The same tools also add the mandatory `anthropic-beta` and `anthropic-version` headers for you.

**"I exported my access token, so that's what gets sent."** That holds only if `ANTHROPIC_API_KEY` is absent. When it sits in the environment next to `ANTHROPIC_AUTH_TOKEN`, the SDK and the `ant` CLI choose the key, so unset it. A hand-built HTTP request carries the token as `authorization: Bearer`, replacing `x-api-key`.

**"Any Claude Console login can mint an Admin API key."** An individual account cannot. It has to create an organization first, on the Console's Organization settings page at `platform.claude.com/settings/organization`. The claude.ai Team plan has no Admin API either, although a company that also has a Claude Console organization can use the Admin API through that organization.

**"Every `read:analytics` key covers the whole company."** Reports that span a parent organization's child organizations call for a `read:analytics` key created at the parent organization level.

**"Console and Enterprise need separate client code."** Endpoints, parameters and response fields are the same for Claude Console and Claude Enterprise organizations, so one integration handles both. Charging cost and token usage back to a claude.ai project or project tag, however, is a Claude Enterprise use.